A fitness-coaching startup prototyped on the Claude API, where its own code retries refused requests on a second model at a reduced cache cost. Now it is choosing between Google Cloud and Microsoft Foundry, and wants the same model choices after the move.

The feature in question is fallback credit, which bills a retry carrying the refusal's `fallback_credit_token` as if the conversation had started on the new model. It is in beta on the Messages API (`fallback-credit-2026-07-01`). Four platforms share one model list: the Claude API, Claude Models on Google Cloud (Anthropic managed), Claude Models on Google Cloud (Google managed), and Microsoft Foundry (hosted on Anthropic). The list is Claude Fable 5.2, Fable 5.1, Fable 5, Mythos 5.2, Mythos 5.1, Opus 5.6, Opus 5.5, Opus 5, Sonnet 5.6, and Sonnet 5.5.

Microsoft Foundry (hosted on Azure) lists only Claude Opus 5.5, Opus 5, Sonnet 5.6, and Sonnet 5.5.